**Why a runner unit refuses a second start**

If a Claude Code self-hosted runner on a Linux VM won't start a second time, the example systemd unit for the self-hosted Agent Proxy (public beta) is working as designed. Retrying is allowed only when no session ran before the first start failed: correct the problem, delete `/var/lib/claude-runner-started`, then start once more. Any other case calls for a new VM. The failure comes from the last `ExecStartPre` line in `claude-runner.service`; the middle line is why the secret must already be there.

```ini
ExecStartPre=+/usr/sbin/nft list chain inet claude_runner runner
ExecStartPre=+/usr/bin/test -s /etc/claude/environment-secret
ExecStartPre=+/usr/bin/mkdir /var/lib/claude-runner-started
```